`client.beta.messages.tool_runner` creates the beta tool runner in the Claude API's Ruby SDK, which runs tools when Claude calls them. It takes `model`, `max_tokens`, `tools` and `messages`, with tool instances in `tools`. `runner.each_message` iterates over Claude's messages, and `is_a?(Anthropic::Beta::BetaTextBlock)` picks out text blocks. `GetWeather` and `CalculateSum` are `Anthropic::BaseTool` subclasses.

```ruby
runner = client.beta.messages.tool_runner(
  model: Anthropic::Model::CLAUDE_OPUS_5_6,
  max_tokens: 1024,
  tools: [GetWeather.new, CalculateSum.new],
  messages: [
    {role: "user", content: "What's the weather like in Paris? Also, what's 15 + 27?"}
  ]
)

runner.each_message do |message|
  message.content.each do |block|
    puts block.text if block.is_a?(Anthropic::Beta::BetaTextBlock)
  end
end
```